**Session groups in Claude Code for VS Code**

Session groups organize sessions in the VS Code sidebar. Claude Code 2.1.229 added them on August 12, 2026. Right-clicking offers the actions to create, rename or delete a group. To move several sessions at once, select them with Cmd-click or Ctrl-click, or with Shift-click.